**We wrote our own classifiers for Claude Approvals, so those runs should count as our traffic and hit the hook, right?**

They don't. Claude Approvals (beta) makes model calls to evaluate your GitHub pull requests, and that includes runs of the custom classifiers your repositories define. Anthropic runs the feature for your organization, and its calls aren't governed requests under Inference hooks, the Claude Enterprise feature that routes governed requests to your AI security server.

So the pull request content, the classifier prompts and the tool calls in those calls never reach your endpoint. You see the results of the calls, without their transcripts.